**Q: What kinds of data does Maven Bio give Claude, and is it just a set of separate lists?**

According to its Claude marketplace listing, Maven Bio gives Claude real-time structured life sciences data of eight kinds: drug products, companies, clinical trials, indications, deals, financings, mechanisms and targets. The listing does not describe separate lists. It says that these records are linked to each other, and also linked to the source documents behind them. A record therefore has two sorts of connection, one to related records in the Maven Bio data and one to the underlying documents that support it.